Set inside the thinking configuration of a Claude API request, `display` controls the content of the stream during the period when the model is thinking. There are three possibilities. The stream can carry nothing readable, it can carry a readable summary of the thinking, or it can carry short progress notes written between tool calls. The third possibility depends on the model, since only some models write those notes.